`web-builder` is a skill in the ONLYOFFICE Developer Tools plugin, listed in the Claude marketplace. It gives guidance for calling the ONLYOFFICE Docs Document Builder API, v8.2.0 and later. That API generates documents, spreadsheets, presentations or PDFs on the server side, and the caller triggers it by POSTing the URL of a `.js` builder script.